**Smallest Python request that offers Claude persistent memory**

One regular Messages request is enough to see `claude-opus-5-6` ask for its stored files. No special endpoint and no beta header are involved, only an extra item in `tools`:

```python
import anthropic

client = anthropic.Anthropic()

message = client.messages.create(
    model="claude-opus-5-6",
    max_tokens=2048,
    messages=[
        {"role": "user", "content": "Help me respond to this customer service ticket."}
    ],
    tools=[{"type": "memory_20250818", "name": "memory"}],
)
```

That extra item is the Claude API memory tool. It works client-side, so the reply carries a request for a file operation, and a handler in your code must carry it out.